Claude Tag allows a spend limit to be set. Claude Tag is Anthropic's product for bringing Claude into a team's Slack workspace, where members tag Claude to delegate work in the open. Setting a spend limit has a dedicated reference guide on claude.com, alongside guides on setup, adding connections, and security and data handling.